**Q: Is there a Claude plugin that can look at my online shop and tell me where people give up before buying? It runs on WooCommerce.**

Yes. The Claude marketplace lists a plugin named WooCommerce Sales & CRO - Automations.app, and its listing describes this job: it audits a Woo (WooCommerce) store URL to find where shoppers drop off. The store's web address is what the audit works from. The "CRO" in the name stands for conversion rate optimization, one of the topics covered by the plugin's ten WordPress ecommerce skills. One disclosure from the listing applies to what you get back: the results may recommend a free signup for Poptin's own service or mention Poptin's paid plans.